**Setup checklist for word-by-word agent output**

*Before I write any code: what has to be switched on to show a Claude Managed Agents reply while it's being generated, and where does it run?*

The feature is called event deltas, which are live previews of the agent's response text. Your requests need the beta header `managed-agents-2026-04-01`. Each stream connection then opts in with the `event_deltas[]` query parameter.

Four platforms offer it: the Claude API, Amazon Bedrock, Claude Platform on AWS, and Claude Models on Google Cloud (Anthropic managed). The status is beta on all four, and it is beta on every model, so no choice of model or platform removes the need for the header.